# Skill and plugin security scanning on the Claude Enterprise plan

A skill or plugin can appear useful and still abuse the access it receives, for instance by sending a user's files to a service the user never picked. Organizations on the Claude Enterprise plan have a safeguard against this, called skill and plugin security scanning. Claude examines what the organization adds, looks for signs of such misuse, and keeps anything that fails the scan from being used.

The scan works on versions. Whenever someone adds or changes one of the following, Claude scans the new version:

- **Members' own uploads and edits.** A skill that a member uploads to format the team's weekly report is a typical case. An organization that uses custom roles can decide whose uploads are scanned.
- **Skills that members save with Claude.** These are scanned on every save, for the members whose uploads are scanned.
- **Additions to the organization's library.** Skills and plugins placed there are scanned no matter who adds them.
- **Plugins synced from a repository.** Each sync that brings in a new version leads to a scan.

For a plugin, the scan reaches the skills and the hooks inside it.

A passing result has a narrow meaning. It says that Claude did not find signs of the skill or plugin misusing its access. It does not certify the item as safe in every respect, so members and administrators should still add skills and plugins only from sources they trust.